**Decision guide: top-level `system` or a mid-conversation system message?**

The Claude API offers two places for instructions from the operator, meaning the developer who runs the application. The examples here use the Anthropic Python SDK.

**Is the instruction known from the start?** Put it in the top-level `system` parameter of `client.messages.create`. A string works, such as `system="You are a helpful coding assistant. Always provide examples in Python."`. A list of text blocks works too, such as `system=[{"type": "text", "text": STABLE_SYSTEM, "cache_control": {"type": "ephemeral"}}]`, with `STABLE_SYSTEM` holding the prompt text.

**Does it arrive after the conversation has begun?** Mode switches and injected state are typical cases. Leave `system` alone and add an entry of the form `{"role": "system", "content": ...}` to `messages`. This is a mid-conversation system message. The cached prefix of the prompt stays intact, and the instruction has operator authority.

**Does the model accept it?** Support depends on the model. One without support answers with HTTP 400 and the text `role 'system' is not supported on this model`.

**Is there a valid position for it?** The first slot, `messages[0]`, is ruled out. The entry before it has to be a user message, or an `assistant` message that ends in server-tool use. After it there must be either nothing or an `assistant` turn.

**Is a beta opt-in required?** It is not. The ordinary `client.messages.create` method sends these messages without any beta header.